Access through Zoom OAuth is either per-user or account-wide, depending on the flow. An app whose access is per-user is using User OAuth or Device Flow. An app whose access is account-wide is using Server-to-Server (S2S) OAuth or the Chatbot flow. The Zoom plugin's OAuth flows guide, in Anthropic's knowledge-work-plugins repository, sets out this difference in the "Account Access" row of its comparison table.